**Briefing for the head of a contracts team: decisions to settle before setup**

The commercial-legal plugin in Anthropic's claude-for-legal GitHub repository learns a team's escalation rules through Part 3 of its cold-start interview. A team that has no escalation matrix to share will be asked about the following matters.

*Sign-off.* The interview wants to know who receives three kinds of finding: a term above playbook, a risk needing a second opinion, and a decision beyond the user's authority. Its examples of above-playbook terms are a higher limitation-of-liability cap and an indemnity structure outside the fallbacks. The reply can name a person, give a role such as the GC (general counsel), the boss or the deal partner, or be "I decide myself." Two skills rely on it. The /escalation-flagger skill uses the resulting matrix to draft the escalation ask, while /review consults it to judge whether a flagged term is the user's to handle or belongs to somebody else.

*Triggers that ignore deal size.* Some terms escalate whatever the dollar value. Unlimited liability, IP assignment to the counterparty and items on the playbook's "never accept" list are the typical answers the skill lists.

*Channel and timing.* Expect to say how escalation happens today, whether by Slack, email, a ticket or a standing meeting, and whether a realistic turnaround is same day, 24 hours or end of week.

*The end of an NDA triage.* The team chooses what someone does with the output once a triage is finished. Sending it with the NDA to a team inbox, submitting it to the NDA workflow in the CLM (contract lifecycle management system) and forwarding it to a contracts manager are the suggested examples. The choice is added as a standing instruction to every NDA review.